**Can I slim down the request that delivers an async outcome?**

*I'd drop `tools` and the wait exchange, as only the summary is left.*

Keep both. The Messages API reads a call's state only from the conversation. The documented request declares the same `tools` as the previous one and carries five alternating `user` and `assistant` messages, including the running result and the `wait` call:

```json
{
  "model": "claude-opus-5-6",
  "max_tokens": 16000,
  "tools": [
    {
      "name": "run_tests",
      "description": "Run the test suite of one package. A run takes minutes.",
      "input_schema": { "type": "object", "properties": { "package": { "type": "string" } }, "required": ["package"] }
    },
    { "type": "wait_20261101", "name": "wait" }
  ],
  "messages": [
    { "role": "user", "content": "Run the tests of the api package and tell me what failed." },
    { "role": "assistant", "content": [
      { "type": "tool_use", "id": "toolu_01", "name": "run_tests", "input": { "package": "api" } }
    ] },
    { "role": "user", "content": [
      { "type": "tool_result", "tool_use_id": "toolu_01", "content": "Started job 12. The tests are still running.", "status": "running" }
    ] },
    { "role": "assistant", "content": [
      { "type": "text", "text": "The tests are running." },
      { "type": "tool_use", "id": "toolu_02", "name": "wait", "input": {} }
    ] },
    { "role": "user", "content": [
      { "type": "tool_result", "tool_use_id": "toolu_02", "content": "A result arrived." },
      { "type": "tool_result", "tool_use_id": "toolu_01", "content": "227 passed, 1 failed: test_login" }
    ] }
  ]
}
```

The last block has no `status: "running"`, so it ends the `run_tests` call. Claude Opus 4.8 and newer models support async tools, which need no beta header of their own.